A novelist named Casimir has been developing a fantasy series with Claude for months. Every new chat begins with the same chore: explaining the world, the main characters and where the plot stands. He wants that background to accumulate so that he does not rebuild it each time.

Claude's memory and project summaries are meant for this. Users on paid plans (Pro, Max, Ultra, Team and Enterprise) can use both to build context across conversations, which goes beyond the recall of earlier messages that all users have within a single chat. Casimir is on the Max plan, so he qualifies. He can keep his series work in a Claude project and draw on memory and the project summary as he moves between conversations. A writer on the Free plan could still refer back to earlier parts of the same chat.